Omitting the field, or sending `"none"`, is what the Model Context Protocol specification revision 2026-07-28 told MCP implementations to do for `includeContext`. The reason was that its values `"thisServer"` and `"allServers"` became Deprecated in that revision (SEP-2596), after being soft-deprecated since protocol version `2025-11-25`. Their removal will come no later than the removal of the Sampling feature. The following two values should not be used in new code:

```json
{ "includeContext": "thisServer" }
{ "includeContext": "allServers" }
```